Memory is the Claude API pattern for agent state that must persist across sessions and not merely within one conversation. Claude reads and writes files in a memory directory, and what it stores there survives process restarts. The memory tool is client-side: Claude works with a `/memories` directory, and the developer implements the storage backend behind it.